**Q: I want to give Claude a one-off system instruction for just the current turn. Do I need to delete it from the history afterward so I'm not billed for it forever?**

No deletion is needed if you use a turn-scoped system message. It is a kind of mid-conversation system message on Claude Platform, meaning a system instruction added partway through a conversation, and it applies only until the next user message. After that point it stays in the history but renders nothing and costs no input tokens. You can leave it where it is. An instruction such as "keep this reply to two sentences" would govern the current turn and stop applying once the user writes again.